During quiet afternoons with no meetings, Dmitri's office signage service receives nothing from Zoom, and he wants the link to stay up through those gaps.

Connection timeouts vary, so the partner-built Zoom plugin's WebSocket connection reference (Anthropic's knowledge-work-plugins repository) recommends a keep-alive, meaning a periodic ping. Its example `ZoomWebSocketClient` sends one every 30 seconds (30000 ms):

```javascript
startPing() {
  this.pingInterval = setInterval(() => {
    if (this.ws?.readyState === WebSocket.OPEN) {
      this.ws.ping();
    }
  }, 30000);
}

stopPing() {
  if (this.pingInterval) {
    clearInterval(this.pingInterval);
  }
}
```

The ping goes out only when `readyState` equals `WebSocket.OPEN`, so a socket in any other state is left alone. `startPing()` runs when the connection opens. `stopPing()` clears the interval and is called in two places: the `close` event handler and the `disconnect()` method.